**Q: Neither P1 nor P2 items are required to ship, so what separates the two in a write-spec PRD?**

They serve different purposes in the `write-spec` skill, which belongs to Anthropic's product-management plugin. P1 is the Nice-to-Have tier of a product requirements document (PRD), and the skill says these should be things you are confident you will build soon, not a wish list. P2 is the Future Considerations tier, explicitly out of scope for v1. The skill calls P2 requirements "architectural insurance" because they guide design decisions even though you are not building them now. So a P1 entry signals expected near-term work, while a P2 entry shapes how the current version is designed.